**I'm tired of refreshing GitHub to see whether my PR passed checks or got reviewed. Can Claude tell me in Slack?**

Claude Tag can follow one pull request for you and post as it moves through CI, review, and merge. Send a message like this in the channel where you want the updates, swapping in your own PR number and repository:

```text
@Claude subscribe to PR #482 in acme/data-pipeline. Post here when CI finishes, a review lands, or it merges, and tag me if anything failed.
```

This creates a subscription, which wakes Claude when there is activity on that pull request. It covers that single pull request only. A routine triggered by other repository events, such as every new pull request, can't be set up from Slack.